**`reason: scan_unavailable` and the two errors it can lead to**

`scan_unavailable`, paired with `status` `errored` in a version's `content_scan`, has no fixed answer in the Claude Enterprise Plugins API. With content scanning on, a request to serve that plugin version makes the server check the scan again, and whatever it finds determines the response. If the result remains unavailable, you get `503`. If the scan could not run, you get `400 scan_failed`. Whether the scan is withholding the plugin from members in this state is not visible in the response.